**My extra parameter never leaves the client on `batches.retrieve()`**

*I thought the SDK forwards any unknown parameter as is. I added one to `client.messages.batches.retrieve()`, got no error, and it isn't in the outgoing request. Where do extras end up?*

Forwarding depends on the call. In the Anthropic TypeScript SDK (`@anthropic-ai/sdk`), an extra undocumented parameter usually lands in the query of a `GET` request or in the body of a `POST` request.

Two cases behave differently: `DELETE` requests, and calls that have no query or body parameters of their own. There the SDK drops the extras silently, with nothing to tell you it happened. `client.messages.batches.retrieve()` belongs to the second group, which explains what you saw.

For such calls, supply the value through the `query` or `body` request option in the last argument.